Noah writes onboarding guides for his company's developers, and his drafts quote the word "ultrathink" many times. When he pastes them into Claude Code for editing, he wants that word treated as ordinary text. So far he has been misspelling it on purpose before pasting and fixing it afterward.

In Claude Code, `ultrathink` is a keyword. The environment variable `CLAUDE_CODE_DISABLE_ULTRATHINK` turns the keyword off when its value is `1`, so he can stop mangling his drafts.

On his Windows machine he uses CMD:

```batch
set CLAUDE_CODE_DISABLE_ULTRATHINK=1
claude
```

That lasts for the current terminal session. To keep it for every session, he runs `setx CLAUDE_CODE_DISABLE_ULTRATHINK "1"` and opens a new terminal. The variable needs Claude Code v2.1.316 or later, so he confirms his version first.